When a match kicks off, a football fan app flips its Claude-powered chat from pre-game preview to live commentary. The TypeScript backend does so by rewriting the top-level `system` prompt, and each flip invalidates the cache. Prompt caching is a prefix match, so changing any byte early in the request invalidates everything after it.

The Claude API offers mid-conversation system messages for operator instructions that arrive late, such as mode switches or injected state. The backend leaves `system` alone and appends an entry to `messages` after the user's turn:

```typescript
messages: [
  ...history,
  { role: "user", content: userMessage },
  { role: "system", content: "Live commentary mode is now on." },
],
```

The cached prefix is preserved, and the instruction carries operator authority. The feature is model-gated: a model without support returns a 400 error reading `role 'system' is not supported on this model`.